# Briefing: Tuning-Related Fixes in the scvi-tools Skill's Spatial Troubleshooting Table

**What the document is.** The scvi-tools skill in Anthropic's bio-research plugin, published in the GitHub repository anthropics/knowledge-work-plugins, has a file named `spatial_deconvolution.md` on spatial transcriptomics analysis. It covers DestVI, which estimates cell type proportions at each spot (a measured location) with the help of an annotated single-cell reference, and resolVI, which builds a spatial model of gene expression.

**What its troubleshooting table lists.** Five issues appear, each with a cause and a solution:

- few common genes
- poor deconvolution
- all spots assigned the same type
- NaN proportions
- slow training

**Which fixes involve settings.** Two of the five solutions ask the analyst to change model or training settings.

*Every spot gets the same cell type.* The file blames over-smoothing. Its remedy has two parts: adjust the model parameters, and check the diversity of the single-cell reference. Settings alone are therefore not the whole recommendation, since the reference data is also to be examined. The table does not say which parameters to adjust.

*Training takes too long.* The cause given is a large spatial dataset. Here the table is specific about the settings and their directions: `max_epochs` goes down and `batch_size` goes up. In the file's code, `max_epochs` is passed to a model's `train` method, as in the step that trains the CondSCVI reference model that DestVI requires:

```python
sc_model.train(max_epochs=200)
```

The table gives no target value for either setting.